**How to draft a personal AI value document in AI Fluency for K-12 Educators**

Claude Academy's course AI Fluency for K-12 Educators has each educator write a personal AI value document, a short and honest record of their intentions, their principles, and the boundaries they want to hold when using AI. The exercise follows these steps.

1. **Open your context document.** This is the document you started in the lesson The 4D Framework and extended with your ethical commitments in the lesson Ethics & responsible AI use.
2. **Ask AI to convert it.** Request a short, clean AI value document organized into three sections: Intentions, Principles, and Boundaries.
3. **Check for two required elements.** The draft needs to capture the 2–3 rules you want to hold yourself to and the one kind of work you will always do yourself.
4. **Make it yours.** Read the draft carefully. Fix whatever doesn't sound like you, add what is missing, and cut what is not true.
5. **Commit to keeping it alive.** The course treats AI ethics and practice as something you never "finish," so add one concrete step you will take this year to stay thoughtful as AI evolves.

A request covering steps 2 and 3 could read:

```text
Here is my context document. Turn it into a short, clean AI value
document with three sections: Intentions, Principles, and Boundaries.
Include the 2–3 rules I want to hold myself to and the one kind of
work I will always do myself.
```

The course describes the result of the exercise as a real first draft, grounded in your own context.